**The `the hook failed` error**

`the hook failed` reports that your `PreToolUse` hook failed on a tool call made from code, for example because the hook couldn't start. It belongs to Code Mode, the experimental Claude Code feature in which Claude writes JavaScript that makes tool calls. Look up the failure in the debug log and fix it. Versions before v2.1.329 show this error. On later versions, you can still see it after you turn off feature-flag fetching during a session.